**Q: I'm filling in our dependency register. What do I record for Resumable Messages under release status, version identifier, and governing terms?**

Here are the three entries:

- **Status:** beta.
- **Beta header:** `resumption-2026-10-08`.
- **Terms:** your agreement with Anthropic, such as the [Commercial Terms of Service](https://www.anthropic.com/legal/commercial-terms), together with the Beta Services section of the [Service Specific Terms](https://www.anthropic.com/legal/service-specific-terms).

The Commercial Terms of Service are an example of such an agreement, so record whichever agreement with Anthropic is yours. For a description field, Resumable Messages is the feature that lets a paused Claude turn be resumed by a later request, and the API bills each request of the turn that it serves.